Why does a three-step lookup take more time and tokens than a single one on the Claude API? Claude has to receive the profile in its context and reason over it before asking for orders, then do the same with the orders before checking inventory. Every step is a separate round trip with its own latency and token cost, three in this example. This call, read, reason, call-again pattern is standard tool use.